A developer at a publishing house has been asked to sketch rules for which documents her company's service should accept when employees upload them to Claude. Before writing anything, she needs to know what information a rule can be based on.

File checks for Inference hooks, which Anthropic released in beta on Claude Enterprise on December 4, 2026, give her three possible inputs. The organization's endpoint, the service that returns the decision, can use a file's details, its Microsoft sensitivity label, or its content. On that basis it allows or denies the file, and it does so before Claude stores it. Her sketch can therefore group the rules under those three headings: details, label and content. The checks apply to files uploaded in chats and classic projects in claude.ai, and they stay off until an Owner turns on Check files.